A developer who uploads a PDF once with the Files API and references it by `file_id` should check the deployment type before using that pattern with Claude on Microsoft Foundry. All models there handle PDFs via the Messages API, but referencing by `file_id` has an extra requirement. The deployment has to be the kind named Hosted on Anthropic.